**Fast mode and the `speed` attribute in Claude Code**

Fast mode became available for Opus 4.6 in Claude Code 2.1.36, and the changelog points to https://code.claude.com/docs/en/fast-mode for more information. The `speed` attribute followed in Claude Code 2.1.41. It was added to OTel events and trace spans, and its stated purpose is fast mode visibility.